**Building a Skill picker with two tabs, "Built-in" and "Ours." Where does the data come from?** *Claude API. I'd prefer not to hardcode the built-in names.*

Both tabs can be fed from the List Skills endpoint. It returns Agent Skills from each of the two sources: the pre-built Skills that Anthropic maintains for all users, and the custom Skills uploaded through the Skills API, which are private to your workspace. The endpoint accepts a `source` parameter that filters results by where the Skills come from, so each tab can ask for its own group. A combined view needs no second endpoint either, since this one already covers both kinds.